A new associate wonders why an agency's fresh guidance would wait for a weekly summary while a story naming the client would trigger an instant alert. Her supervisor points her to the practice profile, the configuration file written by the cold-start-interview skill of the regulatory-legal plugin in Anthropic's claude-for-legal repository.

The skill treats the materiality threshold as the profile's key part, and its template has three tiers:

```markdown
## Materiality threshold

**Always material (alert immediately):**
- Final rule from [specific regulators]
- Enforcement action in our sector
- Anything mentioning [company name]

**Review-worthy (weekly digest):**
- Proposed rules from watched regulators
- Enforcement action outside sector but related to our practices
- New guidance documents

**FYI (monthly roundup or not at all):**
- Speeches, blog posts, academic commentary
- Settlements with no novel theory
```

In this template, new guidance is review-worthy, so it goes to the weekly digest, while anything mentioning the company is always material.